The review-contract skill, part of Anthropic's Legal Productivity Plugin in the anthropics/knowledge-work-plugins repository, has Claude read the entire contract before flagging issues. Its stated reason is that clauses interact with each other. The example it gives is that an uncapped indemnity, one with no ceiling on the amount, may be partially mitigated by a broad limitation of liability in the same contract.